**Q: In the Booz Allen boot-time flaw, how did the device's security key end up unlocked, and how did the model trace it?**

Three chances to lock the key were missed, according to Anthropic's October 6, 2026 article. The key is what a device's power-on code uses to decide whether to lock the device or erase its data. When the key was first saved, the setting that would have protected it was switched off. The code that wrote it to the hardware passed that setting along uncorrected. A separate safeguard that could have locked the key afterward was never turned on. A Claude Mythos-class model found the flaw by following that one setting through two programs written in two different languages, then confirming that nothing ever locked the key.